Every twenty turns, a screenwriting assistant fires off a separate "please recap" call and splices the answer into its message list. The developer would like to delete that plumbing.

Threshold compaction (beta) moves the job into ordinary Messages API requests: when input tokens reach the trigger, 150,000 by default, the API summarizes the older context. It stays off until the request opts in with two things, a `compact_20260112` edit in `context_management.edits` and the `compact-2026-01-12` beta header. In the Python SDK, with Claude Opus 5.6:

```python
client = anthropic.Anthropic()
messages = [{"role": "user", "content": "Outline act one of my heist film"}]

response = client.beta.messages.create(
    betas=["compact-2026-01-12"],
    model="claude-opus-5-6",
    max_tokens=16000,
    messages=messages,
    context_management={"edits": [{"type": "compact_20260112"}]},
)
messages.append({"role": "assistant", "content": response.content})
```

Appending the full `response.content` carries any `compaction` block, which holds the summary, into later requests. The `max_tokens` value caps the summary too, so it needs headroom.